**Parsing `admin_request_resolved` from the compliance feed. Which fields say what request it was and how it ended?**

Three fields on this Compliance API activity, returned by `GET /v1/compliance/activities`, answer that:

- `admin_request_id` is the tagged ID of the request that was answered, in the form `adrq_...`.
- `decision` says whether it was approved or dismissed, with the values `"approved"`, `"dismissed"` and `"unspecified"`.
- `request_type` is a string naming the kind of request, for example `"role_upgrade"`.

A record with `request_type` `"role_upgrade"` and `decision` `"approved"` tells you that a role upgrade request was granted. Have your parser accept `"unspecified"` as a `decision` value too.